**Which imports do I need for a basic Claude call in Java?**

Five classes cover a simple message request with the Anthropic Java SDK:

```java
import com.anthropic.client.AnthropicClient;
import com.anthropic.client.okhttp.AnthropicOkHttpClient;
import com.anthropic.models.messages.Message;
import com.anthropic.models.messages.MessageCreateParams;
import com.anthropic.models.messages.Model;
```

The two client types live in different packages. `AnthropicClient`, the type of your client variable, is in `com.anthropic.client`, while `AnthropicOkHttpClient`, which creates the client, sits in `com.anthropic.client.okhttp`. The other three share `com.anthropic.models.messages`: `MessageCreateParams` describes the request, `Model` offers constants such as `Model.CLAUDE_OPUS_5_6`, and `Message` is the response type.